Amira, a researcher on Claude Code v2.1.210, uses it in two places that aren't git repositories: her home directory and a new folder of survey files. In the survey folder, the allow rules in her `.claude/settings.local.json` are ignored with `this workspace has not been trusted`, while her home directory shows no such warning.

Both results are expected on v2.1.207 and later. To determine that a folder isn't inside a repository, Claude Code has to run git, and it runs that check only after the user accepts the trust dialog. An untrusted folder outside a repository therefore keeps its allow rules unapplied until the dialog is accepted, and updating doesn't change that. The home directory and any other configuration home are exempt and don't wait for the dialog. Amira runs `claude` in the survey folder and accepts the dialog.